**How to run one tool call at a time with Claude Sonnet 5.6 and the Python SDK**

Some applications are simpler when each response asks for a single client tool. The Claude Messages API allows several calls per response by default. Setting `disable_parallel_tool_use` to true within `tool_choice`, with type `auto`, caps that at one.

```python
import anthropic

client = anthropic.Anthropic()

tool = {
    "name": "get_weather",
    "description": "Get the current weather in a given location",
    "input_schema": {
        "type": "object",
        "properties": {
            "location": {
                "type": "string",
                "description": "The city and state, e.g. San Francisco, CA",
            },
            "unit": {
                "type": "string",
                "enum": ["celsius", "fahrenheit"],
                "description": "The unit of temperature, either 'celsius' or 'fahrenheit'",
            },
        },
        "required": ["location"],
    },
}

def get_weather(location, unit=None):
    return "15 degrees"  # stand-in for a real lookup

messages = [{"role": "user", "content": "Do I need a coat in Denver, CO?"}]

while True:
    response = client.messages.create(
        model="claude-sonnet-5-6",
        max_tokens=1024,
        tools=[tool],
        tool_choice={"type": "auto", "disable_parallel_tool_use": True},
        messages=messages,
    )
    if response.stop_reason != "tool_use":
        break
    results = [
        {
            "type": "tool_result",
            "tool_use_id": block.id,
            "content": get_weather(**block.input),
        }
        for block in response.content
        if block.type == "tool_use"
    ]
    messages.append({"role": "assistant", "content": response.content})
    messages.append({"role": "user", "content": results})
```

The definition describes each property separately and marks `location` alone as required, which is why the Python function gives `unit` a default.

Each pass takes the details from the `tool_use` block and runs the function locally. With more than one tool defined, `block.name` would select the function. The loop then appends two messages in order: the assistant's `content`, left untouched, and a `user` message carrying the `tool_result`. The `tool_use_id` field repeats the `id` of the block being answered. "At most one" includes zero, so Claude Sonnet 5.6 might skip the tool, in which case the loop exits on the first pass.